Agent Skills, which extend Claude with packaged instructions and resources, have stable status on four platforms. These are the Claude API, Claude Platform on AWS, Claude Models on Google Cloud (Anthropic managed), and Microsoft Foundry (hosted on Anthropic). The Microsoft Foundry availability covers Hosted on Anthropic deployments only, and the skill version download endpoint is unsupported there.